**Setting up a first evaluation for Claude ticket routing. What should the report contain, and what do I need before I start?**

Start with test cases, because the evaluation needs them to run on. Each one pairs a ticket with its actual intent, the category it should receive.

Anthropic's example evaluation for ticket routing measures two key metrics. The first is accuracy, which comes from comparing Claude's predicted intent with the actual one. The second is cost per classification, which you calculate from the token usage of each API call.

Treat those two as an example set and not a complete list. You might need to assess Claude on other axes, depending on which factors matter for your application.